"Scope expansion" and "WG Member approval" are the last two rows of the example authority table in SEP-2149, the Model Context Protocol (MCP) group governance proposal created 2025-01-15 and marked Final. Scope expansion, the widening of what a Working Group (WG) covers, requires Core Maintainer approval. WG Member approval is handled by WG Member sponsors. Because the table is illustrative, a given Working Group's charter states the authority levels that apply to that group.